**Dark mode for widgets rendered in chat**

Images can vanish in a dark-themed MCP app widget when `mix-blend-mode: multiply` is left on, so that property should be disabled in dark mode. The rest of the theming recipe stores colors as CSS custom properties, overrides them in a `:root.dark {}` block, switches a `.dark` class on `<html>`, and sets `color-scheme`. The widget finds the current theme through `app.getHostContext()?.theme` once `connect()` has run, and `app.onhostcontextchanged` delivers later changes. This is the "Follow host theme" note in the build-mcp-app skill of Anthropic's mcp-server-dev plugin.